**`aud` comes from your metadata**

`aud` is the claim in a workload authorization grant whose value originates in your own metadata instead of with Anthropic or the customer. The grant is the JWT that identifies a Claude Managed Agents agent to your authorization server (beta, available by request). `aud` is an array holding only your server's issuer URL, the URL that identifies your authorization server, written exactly as your metadata has it:

```json
{
  "aud": ["https://auth.example.com"]
}
```